**Identifying which Claude Code skill exceeded the hook limit**

Hook counts and matcher lengths accumulate one skill at a time, so finding the skill that crossed the per-source limit in Claude Code v2.1.304 or later means replaying the failing session with debug logging on. Open a fresh session using `claude --debug`, or, in the Desktop app, begin a new local session by typing `/debug`. Repeat every skill invocation in its original order, counting the ones Claude made. For a skill with no command to type, have Claude invoke it. The offending skill's name appears in the debug log on a line with the text `registers none of its hooks`.